Priyanka, an operations engineer at a freight company, has a script that looks up one of her organization's Claude credentials by its identifier. She now wants the script to change that same record rather than only read it.

Anthropic's beta reference for the Claude API lists an Update API Key endpoint for this job:

```
POST /v1/organizations/api_keys/{api_key_id}
```

She replaces `{api_key_id}` with the ID of the key to change. The path is the same one her script already uses with `GET` to retrieve a single key, so the HTTP method is what separates reading from updating. Updating is also distinct from switching a key's state: enabling, disabling and revoking each have their own endpoint, formed by adding `/enable`, `/disable` or `/revoke` to that path.